**Q: What actually goes wrong if I put everything, static docs and dynamic data alike, into the prompt of a Claude support chatbot? And is the alternative proven?**

With large amounts of static and dynamic context, three problems can follow: high costs, slower response times, and reaching context window limits.

The alternative is Retrieval Augmented Generation (RAG), where only the information relevant to the current query is retrieved and included. For support use cases, RAG has been shown to increase accuracy, reduce response times and reduce API costs. Those results are stated for systems with extensive context requirements, so check that yours fits that description. Anthropic's cookbook has a worked example, the RAG recipe, at https://platform.claude.com/cookbook/capabilities-retrieval-augmented-generation-guide.